How long will the encryption certificate last, and can its refresh be rehearsed today? A developer at a podcast network asks this right after connecting an episode-metadata server to claude.ai from a Linux VM.

In a Docker Compose deployment of an MCP tunnel in Claude Enterprise, the server certificate of the stack's proxy (`mcp-proxy`) lasts 90 days. The setup component's `renew-cert` command renews it when 30 days or less remain, which is the `720h` in this command. Put in the deployment directory's path and run it once:

```bash
cd /path/to/mcp-tunnel && docker compose run --rm -T setup renew-cert --output=dir:/data --renew-before=720h
```

On a new install, the log shows `server certificate not yet due for renewal; skipping`, which is the expected result of the test. The command then gets a daily schedule. It doesn't apply to a deployment that uses your own server certificate, which has no setup component.